**How are the Federation endpoints in the Claude API laid out? I'm trying to get a map before I start scripting.**

The Claude API's Federation endpoints manage workload identity federation (WIF), and they fall into three groups, all under `/v1/organizations/`. Federation issuers have their own collection, federation rules have another, and the workspaces attached to a given rule are nested beneath that rule's ID:

```
/v1/organizations/federation_issuers
/v1/organizations/federation_rules
/v1/organizations/federation_rules/{federation_rule_id}/workspaces
```

Workspace attachments are always addressed through a specific `federation_rule_id`, while issuers and rules are top-level organization resources. Whichever group your script touches, it needs an OAuth access token with the `org:admin` scope, because Admin API keys are not accepted there.